# Claude for Outlook through a third-party platform

Claude for Outlook, the add-in that brings Claude into an Outlook inbox and calendar, can run without Claude accounts when an organization sends its API traffic through an internal LLM gateway, Amazon Bedrock, Google Cloud Vertex AI, or Microsoft Foundry. The gateway pattern is the same one Claude Code uses. This way of connecting is generally available. On these platforms the add-in supports Claude Opus 4.7 and later and Claude Sonnet 5 and later, and earlier model generations are not offered in Outlook there.